`fast-mode-2026-02-01` is the beta header for fast mode, the option that speeds up Claude's output token generation. Its requirement is narrow: it is listed for one API, the Messages API, and one model, Claude Opus 5, whose fast mode is in research preview. Claude Fable 5.2, Claude Mythos 5.2, Claude Opus 5.6 and Claude Opus 5.5 also support fast mode on their respective platforms, and none of them is listed as needing this header.